The ib-check-deck skill's IB Terminology Reference (pitch-agent plugin, Anthropic's anthropics/financial-services repository) handles three casual words for size and quantity in investment banking (IB) materials. "A bunch of" becomes "multiple" or "numerous". "Tons of" becomes "substantial", or the writer quantifies the amount. "Huge" becomes "significant", or the writer again quantifies it with a figure.